Omar, a freelance bookkeeper, keeps a checklist for setting up his tools. He has penciled in four lines for turning on the same reusable task recipe in Excel, then Word, then PowerPoint, then Outlook.

One line covers it. These recipes are Skills, and the Skills he has enabled in his Claude settings are available in all Claude for M365 add-ins. Typing `/` in an add-in's sidebar shows those available for that app, leaving out any that aren't relevant to it.

This holds when Omar signs in directly with his Claude account. If he connects through a third-party platform such as Amazon Bedrock, Google Cloud Vertex AI, Microsoft Foundry, or an LLM gateway, Skills from his Claude settings aren't available, although built-in, admin-provided, and uploaded skills are. The support article "Use Skills in Claude" explains how to enable and manage Skills.